**I break history on purpose in my Claude API test, but with `"error"` I only ever see one bad thinking block. How do I see them all?**

Use `"drop_block"` for that step. `thinking.block_binding.prefix_mismatch_behavior` controls what happens when a thinking block fails the prefix check because earlier content changed. Under `"error"` the request stops at the first invalid block, while under `"drop_block"` the response's `input_transformations` array lists every one, which is what you want when confirming that your deliberate edit gets caught. After you remove that edit and run your real sessions, switch to `"error"`, so any change your code makes returns the 400 and fails the build. Both steps need the `thinking-binding-controls-2026-08-01` beta header on each request.